`project.json` is the file that defines an ecosystem test project for the Anthropic SDK for TypeScript. Creating `ecosystem-tests/<name>/project.json` adds a project, since the runner picks up any directory that has one. Its fields are:

- `description`: what the project covers.
- `steps`: commands as argv arrays, run in order after install.
- `packageManager`: `npm`, `pnpm`, `yarn` or `bun`, which decides the install command.
- `requires`: binaries needed on `PATH`.
- `minNodeVersion`, `perNodeVersion` and `knownFailure`, which are optional.